`anthropic.chat.completions.create` is the span that Claude API tracing produces for requests to the OpenAI-compatible endpoint, `POST /v1/chat/completions`. Tracing has covered this endpoint since December 15, 2026. If an OpenTelemetry destination, the place spans are exported to, is set to Full content, it also receives the prompts and responses of these requests.